Teams that are using Claude in Slack today can lose it when an organization restricts Claude Tag to approved channels in the wrong order. Approved channels should get Claude switched on before anything else, for example through the beta Claude Tag API for Claude Enterprise organizations. The procedure that must come second is turning Claude off by default, since it reaches channels in active use.